`terminalProgressBarEnabled` is a Boolean Claude Code setting, `true` by default, that appears in `/config` as **Terminal progress bar**. While it is on and Claude is working, Claude Code reports an in-progress state to the terminal, which shows a progress indicator on the tab or in the taskbar. That lets you tell from another tab or window whether the session is still busy. Reporting happens only in terminals that support the indicator: ConEmu, Ghostty 1.2.0 or later, and iTerm2 3.6.6 or later. Setting the key to `false` in any settings file ends the reporting.

```json
{
  "terminalProgressBarEnabled": false
}
```